A required tag does not remove `null` values from `tags.claude_apps`, where Claude Platform's Usage and Cost Analytics API (beta, header `analytics-usage-cost-2026-08-24`) reports chat and session tags. Rows with no value remain expected. Among other things, they hold usage in a project that had no value for the tag, even when the chat or session had a value before it moved into that project. They also hold usage in any chat or session that had no value, and every incognito chat belongs to that group.